Upgrading an MCP tunnel Helm release or rotating its tunnel token does not produce a duplicate tunnel, even though an empty `tunnel.id` makes the chart create one at first install. In Anthropic's chart version 2.1.0 for MCP tunnels (research preview on Claude Platform), those operations re-run the setup component used for programmatic access. On such a re-run the component attaches to the existing tunnel by taking its ID from the Kubernetes Secret named `mcp-tunnel`.